Ravi maintains an internal command-line wrapper that has to edit Claude span-export settings for three business units, one on the direct Claude API, one on Claude Platform on AWS and one on Google Cloud (Anthropic managed). He has started writing three separate header lists and wonders what they can share.

All three call Update a Telemetry Destination, which changes a telemetry destination (an OTLP/HTTP endpoint that receives OpenTelemetry spans). The curl examples for AWS and Google Cloud send the same two headers as the direct Claude API example:

```bash
-H 'Content-Type: application/json' \
-H 'anthropic-version: 2026-10-21' \
```

Ravi can define that pair once. The parts that vary are the base URL and authentication: an API key bearer token for the direct API, SigV4 signing with `x-amz-security-token` on AWS, and a `gcloud` access token on Google Cloud. Only the AWS example adds `anthropic-workspace-id`.